Each morning Kwame, a site reliability engineer who works by ear, launches Claude Code, hears one opening line, and then notices a short pause before he gets a prompt. He wonders whether something is hanging.

The pause is deliberate. In screen reader mode, Claude Code's plain-text interface for screen readers, the first line printed is a confirmation such as `[Screen Reader Mode: on via settings]`. Claude Code then waits 3 seconds before it draws the prompt, so that the screen reader can finish speaking that line.

Kwame has two options. He can press any key to end the wait right away. If he wants a different length, for instance because his speech rate is fast, he can set the `CLAUDE_AX_STARTUP_QUIET_MS` environment variable, which controls how long Claude Code waits after the confirmation line. That variable requires Claude Code v2.1.217 or later.